A purple badge with `position` status marks a DeFi position token for which TRES Finance has no data. When TRES does have data, the token is instead rated match, minor or major after the amounts are compared and a delta % is computed. Pairing a DeBank position with its TRES counterpart depends on the protocol name (first word, case-insensitive) and on overlapping token symbols among the children, the underlying tokens. This logic is set out in tres-asset-balance-validation, a skill in the TRES Finance plugin for Claude Code.